Aiko maintains a small agency's in-house Claude Code plugins. She ships fixes weekly, yet colleagues keep running old copies, while the plugins they took from `claude-plugins-official` stay current on their own. She has been posting update reminders in chat.

The difference comes from the default for `autoUpdate`, an optional Boolean in each entry of `extraKnownMarketplaces`, the setting that registers plugin marketplaces. When it is omitted, `claude-plugins-official` and most other official Anthropic marketplaces default to `true`, and third-party marketplaces such as Aiko's default to `false`.

Setting `"autoUpdate": true` alongside `source` includes the marketplace and its installed plugins in background auto-update:

```json
{
  "extraKnownMarketplaces": {
    "agency-tools": {
      "source": {
        "source": "github",
        "repo": "agency/claude-plugins"
      },
      "autoUpdate": true
    }
  }
}
```